List Project Tag Values is an endpoint of the Claude Admin API that returns the values on a project tag key's list. It is called with a GET request, and the tag key's ID goes in the path:

```
GET /v1/organizations/apps/project_tag_keys/{project_tag_key_id}/values
```

The values come back ordered by their lower-case form, so capitalization does not decide their position. The endpoint belongs to the Admin API for project tags, which is in beta for eligible Claude Enterprise organizations.